Effort's reach on Claude Platform is the whole output. The parameter, which controls token spending, influences three kinds of tokens: text responses and explanations, tool calls along with their function arguments, and thinking whenever thinking is active. Two consequences follow from covering every output token. First, the parameter works whether or not thinking is in use. Second, a lower level leads Claude models that support effort to make fewer tool calls and to write them more tersely.